`ANTHROPIC_API_KEY` is the environment variable that the default client of `merchant_agent_runtime` reads, and a token and base URL from the environment work as an alternative. The package is the merchant agent's Messages API turn loop in Anthropic's `commerce-agents` repository. Its tests run without any credentials, because they script the model with `commerce_common.testing.FakeClient`. The command is:

```bash
pytest merchant-agent/runtime-messages-api/tests
```